**Q: A subagent in my Python Agent SDK script worked in its own isolated worktree. Where did its changes end up?**

Look at the `Agent` tool's output, which you read from `UserMessage.tool_use_result`. If Claude Code kept the subagent's isolated worktree, the variant with `status` set to `"completed"` includes `worktreePath`, the location of that worktree. A second key, `worktreeBranch`, names the worktree's branch, and it appears when Claude Code created the worktree with git. Each key is omitted when its condition doesn't apply, so read both with `.get()` and don't assume that a path always comes with a branch.

```python
if result["status"] == "completed":
    path = result.get("worktreePath")
    branch = result.get("worktreeBranch")
```